A market-research dashboard runs an agent that goes silent for long stretches. Now and then the backend's listening loop simply finishes, no exception is thrown, and the report is marked complete while half written. The team's retry logic lives only in a `catch` block.

With Claude Managed Agents, the server can end a quiet session event stream with no error, so the end of the stream doesn't prove the work is done. The client should track whether its loop reached a real exit: a `session.status_terminated` event, or a `session.status_idle` event whose `stop_reason.type` isn't `requires_action`.

Whenever the stream throws or ends before one of those, run the reconnect again. In the TypeScript SDK, open `client.beta.sessions.events.stream(session.id)`, read the history with `client.beta.sessions.events.list(session.id)`, and dedupe on event ID while tailing the live stream. Reading history matters because the stream has no replay.